**Q: Pushing Claude Desktop on 3P config by MDM. Two plugin catalogs, one on GitHub and one on our web server. What's the JSON?**

With MDM or a bootstrap server, each plugin marketplace (a `marketplace.json` catalog of plugins) is one object in the `allowedPluginMarketplaces` array:

```json
[
  {
    "source": "github",
    "repo": "acme-corp/claude-plugins",
    "ref": "a1b2c3d4e5f6a7b8c9d0e1f2a3b4c5d6e7f8a9b0",
    "credentialKind": "userGit",
    "installationPreference": "auto_install"
  },
  {
    "source": "url",
    "url": "https://plugins.acme.example.com/claude/marketplace.json",
    "credentialKind": "inferenceCredential",
    "installationPreference": "available"
  }
]
```

The first entry pins the GitHub marketplace to a commit and installs its plugins automatically. It uses `"userGit"`, so devices need Git installed. The second entry points at a marketplace hosted over HTTPS and lets users choose what to install. In a macOS profile or the Windows registry, encode the whole array as a string.